**How many usage tiers does the Claude API have, and where do I see ours? I just inherited this account.**

On June 26, 2026, the Claude API usage tiers were consolidated into three: Start, Build and Scale. To find which one your organization is in, open platform.claude.com/settings/limits in the Claude Console, which showed both the tier and the current rate limits.

If the previous owner's notes describe a different tier, the consolidation may explain it. Most organizations moved to a higher tier in that change, no organization received lower limits than it had before, and nothing had to be done to make the move happen.